**Retrospective: why our report generator looked frozen in production**

*What happened.* Our app streams Claude API responses and shows progress while Claude writes reports to disk through a user-defined tool. Users reported that the screen stopped updating for minutes, then filled all at once.

*Why testing missed it.* The prototype exercised only a weather lookup whose input was `{"location": "Paris"}`. By default the Claude API buffers each tool-input parameter, waits for it to be fully generated, validates it, and only then emits the `input_json_delta` events that carry it. With a single city name, that delay cannot be seen. It becomes visible once a tool accepts a file body, a code block or a document, because the entire parameter has to exist before any of it streams. At 20K tokens, the gap runs to several minutes.

*The fix.* We added `eager_input_streaming` beside `name` and `description`, at the top level of the tool and not inside `input_schema`:

```json
{
  "name": "write_file",
  "description": "Write text to a file",
  "eager_input_streaming": true,
  "input_schema": {
    "type": "object",
    "properties": {
      "path": {"type": "string"},
      "contents": {"type": "string", "description": "Full file contents"}
    },
    "required": ["path", "contents"]
  }
}
```

*What we changed going forward.* The default rule for the Claude API is that a streamed request with user-defined tools sets this flag on each of them, so we applied it to every such tool, the weather lookup included. The flag removes the API's validation of that input, and it should stay off in any client that has no way to handle invalid JSON. We therefore shipped it together with a check that validates the parsed input against the tool's schema before the tool runs.